**Why some MCP proposals wait longer than others**

Maintainer review time on the Model Context Protocol (MCP) is scarce, so it goes first to the topics that the Core Maintainers have singled out. A Specification Enhancement Proposal (SEP) on an unrelated topic can still be accepted, though it will sit in the queue longer and must be justified more convincingly. Faster review and the strongest odds of acceptance go to SEPs inside those chosen topics, which the MCP roadmap (2026-11-16 update) calls priority areas.